**Q: I want to pull transcripts and survey results from Zoom Virtual Agent. A colleague said the reporting scopes are admin-only and read-only. True?**

Your colleague is right. The granular OAuth scopes reference in the oauth skill of the partner-built Zoom plugin (`anthropics/knowledge-work-plugins`) lists five Report endpoints for Zoom Virtual Agent (ZVA), each with a single read scope ending in `:admin`:

- Get ZVA engagements: `zva:read:list_engagements:admin`
- Get ZVA query details: `zva:read:list_queries:admin`
- Get ZVA Surveys: `zva:read:list_surveys:admin`
- Get ZVA variable details: `zva:read:list_variables:admin`
- Get ZVA transcripts: `zva:read:list_transcripts:admin`

For your case, the relevant two are `zva:read:list_transcripts:admin` and `zva:read:list_surveys:admin`. No plain, unsuffixed form is listed for any of the five.